Suppose an agent in Claude Managed Agents has `web_search` and `web_fetch` enabled, yet searches come back with no results and every fetch ends in an error result. One cause to check is the environment's network setting. Under `limited` networking, both tools deliver content only from hosts on the environment's permitted list: fetches to other hosts fail, search results from other hosts are dropped, and an empty list yields no pages or results. That list is `allowed_hosts`.